Plugins in an organization's plugin marketplace that lack their own installation setting fall back on an organization-wide one: `required`, `auto_install`, `available` or `not_available`. Should the stored value be one the API has not yet named, it comes back unchanged. On members' personal plugin marketplaces, the field is null. In the Anthropic Terraform provider, this fallback is exposed as `default_installation_preference` on the items of the `anthropic_beta_plugin_marketplaces` data source.